**Decision guide: does the MYOB plugin for Claude fit the job?**

The Claude plugin marketplace includes a listing called MYOB, introduced with the line "Understand your MYOB business finances with Claude." Three questions help in judging whether it suits a task.

**1. Is the goal to look at figures or to change them?** According to the listing, MYOB MCP (the name it uses for the integration) offers a quick view of MYOB Business numbers that is read-only. Checking business performance from inside a Claude conversation fits that description, while editing records falls outside it.

**2. Does the subject match what the plugin covers?** The listing says coverage runs from profit and loss to sales, receivables (money customers owe) and payables (money the business owes), delivered with plain-language summaries and clear tables. It names seven tools, the operations available to Claude. The table pairs each tool with the subject that its name indicates.

| Subject indicated by the name | Tool |
|---|---|
| Profit and loss | `myob_get_profit_loss` |
| Sales invoice totals | `myob_get_sales_invoice_totals` |
| Outstanding customer balances | `myob_get_outstanding_customer_balances` |
| Outstanding payables | `myob_get_outstanding_payables` |
| Standard payment terms | `myob_get_standard_payment_terms` |
| Financial year dates | `myob_get_financial_year_dates` |
| Business information | `myob_get_business_info` |

A business owner who wants to know what customers still owe, for example, would find the closest match by name in `myob_get_outstanding_customer_balances`.

**3. Is a beta feature acceptable?** A note on the MYOB listing states, "This feature is currently in beta." That status applies to the plugin, including the seven tools in the table.